# How to control which models appear in the Claude Code `/model` picker

**1. Set the allowlist.** Add `availableModels` to managed or policy settings. Claude Code hides every excluded model from the picker. This list keeps only the Sonnet and Haiku families:

```json
{
  "availableModels": ["sonnet", "haiku"]
}
```

**2. Check how your provider treats listed model IDs.** If the list names a specific model ID that has no built-in picker row, such as an older pinned version, the result depends on where requests go.

* On the Anthropic API, Claude Platform on AWS, Claude apps gateway, or an LLM gateway set through `ANTHROPIC_BASE_URL`, a listed Anthropic ID for an Opus, Sonnet, or Haiku version appears as its own labeled row. The row is absent if you set `replaceBuiltInOptions` in a `modelPicker` lineup. Users on versions before v2.1.199 could reach such an ID only by typing `/model <id>`.
* On Amazon Bedrock, Google Cloud's Agent Platform, or Microsoft Foundry, no row is added unless the ID begins with `anthropic.`. Mantle model IDs have that prefix.

**3. Add missing rows on those three cloud providers.** Put the version in a `modelPicker` lineup in addition to the allowlist. Lineups accept IDs written in your provider's format.

**4. Account for embedding platforms.** When a platform embeds Claude Code and sets `CLAUDE_CODE_PROVIDER_MANAGED_BY_HOST`, the host's model configuration outranks your managed model settings. Your managed `availableModels` list remains in force there unless the host supplies an allowlist of its own.